Prompt caching on Claude Haiku 4.5 has three rates, each stated per million tokens (MTok). A 5-minute cache write costs $1.25 / MTok, a 1-hour cache write costs $2 / MTok, and a cache read costs $0.10 / MTok. For comparison, the model's base input price is $1 / MTok. These figures are specific to Haiku 4.5.